**I thought delivering skills directly from an MCP server was already a finished, standard part of the protocol. Correct?**

Not as of April 22, 2026. On that date Anthropic wrote that the MCP (Model Context Protocol) community was actively working on an extension for delivering skills directly from servers. Its purpose is to make the pairing of a skill with a server portable across every client. With it, a client would inherit the relevant expertise automatically, versioned together with the API that the expertise depends on. Skills here means the procedural knowledge of how to use a server's tools. Anthropic said it expected the pattern to see broad adoption as the extension stabilizes.